**`app.ontoolresult` and `app.ontoolinput`**

`app.ontoolresult` and `app.ontoolinput` are two handlers on the `App` class from `@modelcontextprotocol/ext-apps`, the class an MCP app widget uses to communicate with the host that renders it in a chat iframe. Both run in the host-to-widget direction, and each is set by assigning a function. The `build-mcp-app` skill in the `mcp-server-dev` plugin lists their roles: `ontoolresult` receives the tool's return value, while `ontoolinput` receives the tool's input arguments, meaning what Claude passed in the call.

```js
app.ontoolresult = fn
app.ontoolinput = fn
```